A Python tool for a cycling club has Claude analyze members' ride logs with code execution, a server-side tool. The developer sends requests from two places and wonders where handling for interrupted turns belongs.

Such turns come back from the Claude API with `stop_reason: "pause_turn"`, set when the server-side sampling loop reaches its iteration limit. A dedicated resume block goes right after every request, before other `stop_reason` checks:

```python
for _ in range(5):
    if response.stop_reason != "pause_turn":
        break
    messages.append({"role": "assistant", "content": response.content})
    # once a response has a container, also pass container=<last container.id>
    response = client.messages.create(
        model="claude-opus-5-6", max_tokens=16000, messages=messages, tools=tools
    )
if response.stop_reason == "pause_turn":
    raise RuntimeError("giving up: turn still paused after 5 resumes")
```

The `range(5)` cap prevents infinite loops. A loop that already appends and resends paused turns can skip this block, though it must still cap its resumes.